**The HubSpot private app for Claude Tag**

A private app in HubSpot is the source of the credential that the Claude Tag HubSpot connector uses. An admin creates the private app and selects the read scopes that the team needs. The typical selection is:

- `crm.objects.contacts.read`
- `crm.objects.companies.read`
- `crm.objects.deals.read`

The token from that app then goes into the connect form in Claude Tag. HubSpot publishes its own guide to private apps at developers.hubspot.com.